**Q: I've maintained a few API clients, and streaming tests often hand pre-parsed events straight to the merging code. How do the tests for Anthropic's shared SDK accumulator fixtures feed in their data?**

They start from the raw response. As documented in `fixtures/README.md` of anthropics/anthropic-sdk-php, tests replay the `<case>.txt` file, a verbatim capture of an HTTP streaming response, through a mock transport. They then consume it via the SDK's real streaming entrypoint. This exercises the whole path: HTTP, SSE decoding (parsing the `event:`/`data:` frames of the `text/event-stream` body), the stream wrapper, response headers, and accumulation. Accumulation is the step that folds `message_*` / `content_block_*` events into the same message that the non-streaming endpoint returns.